A technical writer named Tomás has a link checker that fires after Claude Code edits his Markdown pages. Some edits never get checked, and he notices that it happens whenever he taps `Esc` mid-edit to add a thought.

The checker is a `PostToolUse` hook, which Claude Code runs after a tool call succeeds, and `Esc` cancels such hooks at once. When the check has to run, Tomás should send his message with `Enter` or `Ctrl+Enter` instead.

`Enter` is the gentler choice: it queues the message without interrupting the turn, so the hooks keep their usual `timeout`. `Ctrl+Enter` can end the turn, and in that case (from v2.1.319) the hooks get only 10 seconds once the tool finishes. It also behaves like `Esc` in some cases, such as when background tasks are disabled.